**Claude apps gateway with Amazon Bedrock upstream**

The Claude apps gateway needs extra attention to search when it uses Amazon Bedrock upstream for any model. Claude Desktop on third-party (3P) can't see which upstream the gateway routes to, so administrators should configure the built-in web search, the bundled `websearch` server that runs in the desktop app. An organization that prefers to turn web search off instead adds `"WebSearch"` to `disabledBuiltinTools` in the gateway's Claude Desktop overlay.